Sofia is studying how clients learn about a server under the 2026-07-28 revision of the Model Context Protocol. She connects with the MCP Inspector, looks through the discovery response, and can't find her server's name or version among the main fields.

On a modern connection, meaning one that uses the 2026-07-28 revision, the `server/discover` request supplies these:

- `capabilities`, which includes `extensions`
- `instructions`
- `supportedVersions`, the list of supported versions

The server's name and version are carried elsewhere. They arrive in the result's `_meta` object, under the key `io.modelcontextprotocol/serverInfo`, so that is where Sofia should look.

She only sees this on a modern connection. The Inspector's per-server Protocol Era setting defaults to `legacy`, which sends a plain `initialize` and does no probing, so the server must be set to `modern` or `auto` first.